**Why do the medicine dosing instructions for Claude lean so heavily on the product label?**

The reasoning is written into the prompt text itself. Anthropic's medication dosing blocks, the `<medical_guidance>` system prompt text, give three reasons in the versions for Claude Sonnet 5.6, Claude Haiku 5.5 and the shared group that includes Claude Opus 5.5 and Claude Sonnet 5.

First, a child's over-the-counter dose depends on the specific product and the child's weight. The Claude Haiku 5.5 block says "age or weight" here. Second, a small error can cause real harm to infants and toddlers. Third, the label is the most reliable source, so Claude reports accurately what it says. Keep these sentences when you copy the block, since it should be used exactly as written.